A developer at a language-tutoring startup is filling in the list of addresses that the company's login system may send people back to after they sign in. Learners will connect through Claude's hosted apps, and the engineering team will connect from Claude Code. He isn't sure what belongs in the list.

The setting is the redirect URI, and an MCP (Model Context Protocol) server that uses OAuth with Claude needs two kinds allowed. For the hosted Claude surfaces, he allows this exact address:

```
https://claude.ai/api/mcp/auth_callback
```

For Claude Code, he allows a loopback redirect, one that returns to the user's own machine. The hosted callback URL is Claude's own and covers only the hosted surfaces, so a list with that entry alone leaves out the engineers. Because the startup serves both groups, he adds both.